A provisioning script at a car-wash franchise runs a find-and-replace over every template, filling anything that looks like a variable. Its author is about to apply it to the files that link Claude Enterprise to the franchise's membership MCP server, and one file should be excluded.

In a Docker Compose MCP tunnel, `config/tunnel-client.yaml` configures the tunnel client, and its `relay` block looks like this:

```yaml
relay:
  tunnel_id: ${TUNNEL_ID}
  token_file: /etc/tunnel-client/connect-token
```

Leave `${TUNNEL_ID}` exactly as written, without swapping in the `tnl_01...` value. The real ID goes in `.env`, and the Compose file passes it to the `tunnel-client` service as the `TUNNEL_ID` environment variable. The `token_file` path is where Compose mounts `data/connect-token` inside the container. When creating the file from bash or zsh, the reference command uses a quoted heredoc, `<<'EOF'`.